Group rows in the Main rivals table of the asset-comps skill (Anthropic's anthropics/life-sciences repository) collect two kinds of Level 1 program, one row per group, placed by the group's latest stage. One group is same-target programs that haven't reached Phase 2. The other is programs confined to one country outside the US and EU, under review or in trials there only, and approved nowhere for the indication. Each group row names every program with its company and stage, while cited figures go in the Pipeline table. A program under FDA or EMA review, or in trials in the US or EU, keeps its own row and paragraph.